**Keeping the provisioning path fixed across cluster upgrades**

Upgrading a Kubernetes cluster can change which Agent Sandbox API versions it serves, but it should not move CMA sessions from the direct path (the dispatcher creates Sandboxes itself) to the claim path (it creates SandboxClaims), or the reverse. `cma-dispatcher` prevents that by making the operator state the path whenever the version is detected automatically. In practice, `-api-version auto` needs an explicit `-claim-mode`, either `sandbox_claim` or `direct`.